**`deploymentMode` in Claude Desktop**

`deploymentMode` is an enum managed configuration key ("Deployment mode") that Claude Desktop added in v4.16336.0 on 2026-11-03. It accepts `any`, `3p` or `1p`. In JSON it belongs to the `authentication` object:

```json
{
  "authentication": {
    "deploymentMode": "<any|3p|1p>"
  }
}
```

The app reads the key from two places only: device management (MDM) or a local configuration file. If a bootstrap server, which delivers configuration remotely, serves a value for it, that value is ignored.